A junior developer at a podcast network wrote a parser that treats the reply to her key-listing request as a plain array. It crashes on the first line, because the reply is an object with the keys nested inside.

The List API Keys endpoint of the Claude API, `GET /v1/organizations/api_keys`, returns four top-level fields. `data` is the array of APIKey objects, and it is what her loop should read. `first_id` is the first ID in `data`, and `last_id` is the last one; each is a string or null. `has_more` is a boolean that indicates whether more results exist in the requested page direction.

Her fix has two parts. She iterates over `data` instead of the whole response, and she declares `first_id` and `last_id` as nullable so that a null value does not break the parser.